Beyond the standard library, a Go program needs three imports to call Claude on Amazon Bedrock (`bedrock-runtime`) with a bearer token in code: the Anthropic Go SDK, its `bedrock` subpackage and the AWS `aws` package. Pin the SDK to its last major version before API version `2026-10-21`, since Claude Opus 4.6 can answer that version with a 400 error. The method that produces the reply is `client.Messages.New`.

```go
import (
	"context"
	"fmt"

	"github.com/anthropics/anthropic-sdk-go"
	"github.com/anthropics/anthropic-sdk-go/bedrock"
	"github.com/aws/aws-sdk-go-v2/aws"
)
// ...
	client := anthropic.NewClient(bedrock.WithConfig(aws.Config{
		Region:                  "us-west-2",
		BearerAuthTokenProvider: bedrock.NewStaticBearerTokenProvider("your-bearer-token"),
	}))

	message, err := client.Messages.New(context.TODO(), anthropic.MessageNewParams{
		Model:     "us.anthropic.claude-opus-4-6-v1",
		MaxTokens: 1024,
		Messages: []anthropic.MessageParam{
			anthropic.NewUserMessage(anthropic.NewTextBlock("Why is the sky blue?")),
		},
	})
	if err != nil {
		panic(err)
	}
	fmt.Println(message.Content[0].Text)
```